Where the encrypted prompts, responses, and model reasoning (Sealed Safety Data) are stored decides whether a workspace is on Enterprise Frontier Safeguards (EFS), currently in beta. While Anthropic holds them, the workspace has neither EFS nor Zero Data Retention (ZDR). An EFS-eligible workspace in that position can still encrypt with its own key (CMEK) and, on Claude Platform (the Claude API), switch off review of findings by Anthropic staff, known as Anthropic Human Review. These features together are named Enterprise Data Controls.